**What an eval runner records for each case**

For each case repetition in a hill-climbing loop (`/claude-api hillclimb`, which reruns a fixed eval while a Claude-powered app is changed), the runner saves an identifier, accepted as `prompt_id`, `id` or `case_id`, plus the repetition number `rep`. The complete prompt text goes in `prompt` for display in the report, and the first item of `tags` sets the main grouping. Scoring uses `grade` and `explanation`. The call is described by `model`, `latency_s`, `tool_calls`, `web_searches` and `usage` with `input_tokens` and `output_tokens`. Performance keys get no spelling tolerance and must match exactly. Together these keys form one row of `results.jsonl`.